**Code Review admin option to review every repository**

The Code Review admin settings gained an option, listed in the Claude Code 2.1.304 changelog, to review every repository in a GitHub organization. It includes repositories that are added later. With the option, the repositories do not have to be selected one by one.